**Glossary: repository access terms for Claude Tag Bundles**

These terms come from the Claude Tag API, which is in beta and open only to Claude Enterprise organizations.

**Bundle object.** The resource `beta_claude_tag_bundle` on `beta/organization/claude_tag/bundles`. It contains a name, a description, and instructions. The access that the Bundle grants isn't in it.

**Write access list.** One of a Bundle's two repository lists. Its field is `repositories`, or `Repositories` in C# and Go.

**Read-only list.** The other repository list. Its field is `read_only_repositories`; Java and PHP spell it `readOnlyRepositories`, and C# and Go spell it `ReadOnlyRepositories`.

**`owner`.** The part of a repository entry that names a GitHub organization, such as `acme` in `acme/api`.

**`host`.** The leading part of `host/owner/repo` or `host/owner/*`, which names a GitHub Enterprise host. `github.com` is never written in this position. An entry for github.com starts at the owner: `owner/repo` or `owner/*`.

**Connected GitHub organization.** An organization that meets the test for its host.

* On github.com there are two conditions: Claude's GitHub App is installed in the organization, and the organization is connected in claude.ai.
* On a GitHub Enterprise host that's set up in claude.ai, the organization has that host's GitHub App installed.

A personal account isn't a connected GitHub organization, and neither is an organization whose installation is suspended.

**Reach.** What the GitHub App can get to. On github.com and on a GitHub Enterprise host alike, the App reaches the repositories that its installation covers.